A team lead who maintains written instructions for AI helpers finds that they go stale unless someone keeps editing them, and she has no one to spare for it. Anthropic's case study describes how Notion's Claude Managed Agents setup handles this. Notion keeps a shared skills database, a store of skills that future Claude sessions draw from. Completed work feeds back into that database. When tasks are finished, Claude identifies lessons from them and updates the skills accordingly, so a later session starts from what earlier work taught. The case study states the effect: agent performance improves over time without manual maintenance. In that arrangement, the updating the team lead does by hand is done by Claude as part of the loop from finished task to revised skill.